Lena, a QA engineer, is writing a small tool that reads the pass/fail results of her team's skill tests. Each colleague has been recording results in a different layout, and she wants one.

The Agent Skills eval workflow stores each run's results in `grading.json`, in the run's `with_skill/` or `without_skill/` directory. Its `assertion_results` array has one entry per assertion (a verifiable statement about the output), with `text`, `passed` (true or false) and `evidence`. A `summary` object holds `passed`, `failed`, `total` and `pass_rate`. One entry looks like this:

```json
{
  "text": "Both axes are labeled",
  "passed": false,
  "evidence": "Y-axis is labeled 'Revenue ($)' but X-axis has no label"
}
```

With three of four assertions passing, the summary field reads:

```json
"summary": {
  "passed": 3,
  "failed": 1,
  "total": 4,
  "pass_rate": 0.75
}
```

An agent, a script or a person can produce the file.